**Direct links for deleting retired admin keys**

**Q:** Wiki page needs exact URLs. Where does each kind of Anthropic Admin API key get deleted after rotation?

**A:** There are two addresses, one for each kind of Admin API key (the key type that manages and reports on an organization).

| Kind of key | Delete it at |
| --- | --- |
| Console Admin API key (Claude Console organization) | https://platform.claude.com/keys/admin-keys |
| Enterprise Admin API key (Claude Enterprise organization) | https://claude.ai/admin-settings/api-access |

The first link opens the **Admin keys** page in the Claude Console. The second opens the API settings page in claude.ai, also reachable as **API** under **Organization settings**. Note on your wiki that deletion is the final step, after the program runs successfully on its new key.